A sports site publishes match recaps written through the Claude API, and beating rival sites after the final whistle matters. The editor has set a ceiling on spend per recap. A developer turns on fast mode (the `speed` field, which buys faster output from the same model with dollars), sees quicker recaps, and drafts a one-number report.

A sound decision needs more. Fast mode is measured on the site's own workload, because seconds depend on the model, the workload, traffic load, time of day and the network. Its cost counts against the editor's ceiling. And its result is shown beside what the changes that add no cost achieve on their own, such as a tighter output shape or a lower effort level.

With those results side by side, the editor can see how many seconds the extra spend is buying.